`references/science.md` is a reference file of the `k12-lesson-plan-creation` skill in Anthropic's GitHub repository anthropics/k12-teacher-skills. Its title is "Science — lesson pedagogy", and its path in the repository is `plugin/skills/k12-lesson-plan-creation/references/science.md`. The skill, which builds classroom-ready, standards-aligned lesson plans, loads this file when the subject of the lesson a teacher requests is science.